**I assumed SonarQube's plugin for Claude is just another AI model grading the code. Is that how it works?**

That isn't how SonarSource describes it. According to its listing in the Claude plugin marketplace, SonarQube uses multi-layered analysis that is built on deterministic verification and complemented by AI-powered capabilities. The order matters: deterministic verification, meaning checks that give the same result for the same input, is the foundation, and the AI-powered capabilities are an addition to it. SonarSource says this design allows Sonar to enforce organizational standards "consistently, repeatedly, and automatically." So AI plays a part in the analysis, but SonarSource presents it as a complement to the deterministic checks and not as the basis of the product.